# Case study: a floor-plan labeling agent moves from Claude Opus 4.5 to Claude Opus 5.6

A team runs an agent that marks doors and windows on floor-plan images by returning points and bounding boxes. Their Python code rescales those coordinates using the model's image limits, stored as constants.

```python
# Claude Opus 4.6, 4.5 and 4.1
MAX_LONG_EDGE_PX = 1568
MAX_VISUAL_TOKENS = 1568

# Claude Opus 5.6
MAX_LONG_EDGE_PX = 2576
MAX_VISUAL_TOKENS = 4784
```

**The constants came first.** Claude Opus 5.6 supports high-resolution images automatically, with no opt-in. Rescaling logic that still assumes the lower limits can produce wrong coordinates, so the team replaced both values before switching the model ID.

**Resolution became a choice.** A full-resolution image can take about three times as many tokens as it did under the old limits. The team kept full detail for dense plans with small symbols and downsampled the simple ones, where extra pixels added nothing.

**A scheduled status rule was removed.** The old loop forced a status message after every three tool calls. During long agentic tasks, Claude Opus 5.6 writes progress updates itself, so the team dropped the schedule and prompted for progress updates instead. That advice holds for code from Claude Opus 4.6 and 4.1 as well.

**A new tool became available.** Some plans live in a web-based property portal. Claude Opus 5.6 supports the browser use tool, which handles tasks inside webpages. For code coming from Claude Opus 4.7, 4.6, 4.5 or 4.1, that support is new, and the team added it to their list of options for the portal work.